Contractors at a design agency report that their company login is missing from Claude's sign-in page. The operations manager fears that they are locked out, although one contractor says that she got in from the agency's own login portal.

Both observations can be true. The Compliance API's effective organization settings, from GET `/v1/compliance/organizations/{organization_id}/settings`, include `identity_providers`, the parent organization's identity provider (IdP) connections. In each entry, `shown_at_sign_in` says whether the sign-in page lists that connection while its single sign-on is enabled. When it is false, people can still sign in by starting from the identity provider.

The manager should find the contractors' connection by `id` and read two fields. With `sso_enabled` true and `shown_at_sign_in` false, the connection is enabled but unlisted, and contractors begin at the identity provider. The `identity_providers` setting is returned only to API keys that are not restricted to a single organization.